**Isn't thinking always excluded from Claude's input token count?**

*I've been assuming that thinking blocks are scratch work and never show up as input. Is that right for the Claude API's token counting endpoint?*

No. With the token counting endpoint (`messages/count_tokens`), thinking that belongs to the current assistant turn is counted as input tokens. The stripping you may have in mind applies only to previous assistant turns, and only on models that keep just the last turn. Models that keep all prior turns count that earlier thinking as well. When you estimate the size of a request, leave room for any thinking in the current assistant turn, because it will be part of `input_tokens`.